An elevator-maintenance agent asks for fault codes through a tool, and the loop around it follows old habit: append Claude's reply, append the tool output, send both. Now that the server holds the conversation, that second request returns an error.

With message threads, a beta feature of the Claude Messages API (header `message-threads-2026-08-12`), the stored conversation already includes Claude's previous response. A continue request, sent with `"thread": {"type": "continue", "previous_message_id": "<previous response id>"}`, must never repeat a message the thread has, and one that starts with the previous response fails.

In this tool loop, the new messages usually begin with a `user` message holding the `tool_result` blocks that answer the previous `tool_use`. When a technician types a question instead, they usually begin with that next user turn. Claude's replies still go into the agent's own copy of the conversation.